A converter script is on the to-do list at an event-catering planner: the developer assumes that instruction folders kept in Git need a different layout from the ones he uploads to his workspace. Claude Managed Agents (beta) needs no converter. A custom skill is a directory containing a `SKILL.md` file plus any supporting files, uploaded as a zip archive or as individual files. Repository skills, which a session loads from a mounted GitHub repository, use the same `SKILL.md` format.

Only the delivery differs. An uploaded skill gets a `skill_*` ID that goes in the agent's `skills` array. A repository skill sits at `.claude/skills/<skill-name>/SKILL.md` in the repository root, and a session in a cloud sandbox discovers it at start through the `github_repository` resource. His `quote-builder` folder can be committed there as written. Repository skills load without a review step, so he should mount only a repository he trusts.